A junior analyst at a small fund has to brief her portfolio manager on a retailer that reports next week. The manager has said he will read the argument first and flip to charts only to check it, and she wonders how a generated preview would be laid out.

The earnings-preview-single skill, part of the S&P Global partner plugin in Anthropic's GitHub repository anthropics/financial-services, produces a self-contained HTML earnings preview that targets 4-5 pages. It divides the report into two halves. Pages 1-2 are narrative, and pages 3-5 hold the figures, meaning all charts and tables. The skill instructs Claude to keep the two halves tightly integrated. After them comes an appendix titled "Data Sources & Calculations", which the skill marks as mandatory and says not to skip or abbreviate. Her manager gets the argument up front and the charts behind it.